**New to partner branding, sorry if this is basic.** *Our travel-planning agent is called Wayfarer, and customers know it by that name. We've rebuilt it on Claude Managed Agents and would like to tell people that Claude is underneath. Is there an approved way to phrase that?*

Yes, and Wayfarer keeps its name. The branding guidelines for Claude Managed Agents, a beta feature, include a pattern for partners who have an existing agent name: "{YourAgentName} Powered by Claude". Your agent's name replaces the placeholder, which gives you "Wayfarer Powered by Claude". The credit is your choice, because Claude branding is optional for partners. If you use it, keep the rest of the product in your own branding so that it doesn't appear to be Claude Code, Claude Cowork, or another Anthropic product.